A tabletop role-playing companion offers game masters a slider from "sensible" to "wild" for the character names and backstories it generates. Behind the slider, the code adjusts numeric fields in each Messages API request to Claude Haiku 4.5. The team is now porting the feature to Claude Haiku 5.5.

Those fields are the sampling parameters: `temperature`, `top_p` and `top_k`. Requests to Claude Haiku 5.5 should omit all three, so the port begins by deleting them wherever the code builds a request, including shared helpers that add defaults.

Prompting takes their place as the way to guide Claude Haiku 5.5's behavior. The slider can stay in the interface and select wording instead of numbers. One end might add "Use familiar, conventional fantasy names," and the other "Invent unusual names and surprising backstories."